The `/explore-data` skill belongs to the Data Analyst plugin in Anthropic's knowledge-work-plugins GitHub repository, and it profiles a table or uploaded file before analysis begins. Among its reference material is a set of SQL patterns for schema discovery, meant for use when a data warehouse is connected. Three are written for PostgreSQL: one lists the tables in a schema, one returns column details for a table, and one reports table sizes. A fourth is a general pattern for row counts, run once per table.